The write-spec skill of Anthropic's product-management plugin sorts the requirements in a product requirements document (PRD) into three categories: Must-Have (P0), Nice-to-Have (P1) and Future Considerations (P2). Each comes with acceptance criteria. For success metrics, the skill asks for leading indicators, which change quickly, and lagging indicators, which change over time, with specific targets.